**I'm new to Managed Agents on Amazon Bedrock. How can I tell whether my session is working, waiting for me, or finished?**

Read the status events on the session stream, `GET /anthropic/v1/sessions/{session_id}/events/stream` in the beta Claude API. Four of them describe the session's state:

- `session.status_running`: the session is actively running and the agent is working.
- `session.status_idle`: the agent has paused and is awaiting user input.
- `session.status_rescheduled`: the session is recovering from an error state and is rescheduled for execution.
- `session.status_terminated`: the session has ended, through either an error or completion.

Two distinctions are worth coding for. A rescheduled session is recovering rather than finished, and a terminated session did not necessarily fail, since completion produces the same event type.